# Questions about the Recently blocked tab in Claude Code

**What is the tab for?**
In a terminal session of Claude Code, it lets you approve actions blocked by auto mode, the mode in which a classifier reviews tool calls instead of prompting you routinely. Run `/permissions`, select **Recently blocked**, highlight a row, and read the command or input under the list. Pressing `r` approves the action and lets Claude retry it, and `Esc` closes the dialog and applies the approval.

**Can I approve something without Claude retrying right away?**
Yes. Press `Enter` on the row and then `Esc`. The row disappears from the tab, and Claude may retry the action after your next message, once it has finished.

**I used `Enter` on one row and `r` on another. Why is the first row still there?**
With that combination, the row approved with `Enter` remains on the tab and Claude hears nothing about that action. Approve it the next time you open the tab, or use `r` on both rows.

**How do I undo an approval?**
Press `Enter` on the row before you press `Esc`. This works for approvals made with either `Enter` or `r`.

**How do I leave without applying anything?**
Press `Ctrl+C` twice. The dialog closes and your approvals are discarded, whereas `Esc` would apply them.

**Why does a row say `This row can't be approved here`?**
The tab refuses approval when a row can't display its entire command or input. If the action was one you meant, say so in your next message, and Claude may try it again.